**Will my system prompt or tool schemas appear in a customer's Transcripts?**

I've spent a long time on our system prompt and tool setup. With Enterprise Frontier Safeguards (EFS) and a bucket held by my customer, do the Transcripts their team reads contain those?

**Answer:** On Claude Platform, no. EFS Transcripts, the readable copies of prompts and responses, omit four things there: your system prompt, tool definitions, MCP server definitions, and output schemas. Tool calls and their results do still appear, as do user messages and Claude's responses. Omission from Transcripts isn't full secrecy, though. A customer who holds the bucket and sends requests might still infer your system prompt or tool definitions, even with no Safety Case, so keep secrets out of them.